Nine tools whose names start with `get_` handle retrieval in one Claude marketplace plugin for privacy policies and cookie banners. One is `get_scan`, which sits with `start_scan` as a scan tool. The remaining eight, in alphabetical order, are:

```
get_cookie_solution
get_pcp_service
get_pricing_package
get_privacy_cookie_policy
get_site
get_site_pcp_service
get_terms_conditions
get_user
```

This set of retrieval tools comes with the iubenda plugin for Claude, which lets users manage a website's privacy compliance by asking Claude.